# Onboarding note: declared versus available

Welcome to the agent team. Before you touch our Claude Messages API code, learn how async tools depend on the wait tool, whose name is always `wait`.

A request counts as using async tools once it has the wait tool, a running result, or a late result. A running result is a `tool_result` that sets `status: "running"`. A late result arrives after an earlier result of the same call. Only a custom tool that the request defines can have either kind.

As soon as `messages` hold a running or late result, the API checks two separate things.

**Is the wait tool declared?** `tools` needs an entry for it. Without one you get `a request with a running or late result needs an entry for the wait tool`. Add the entry. A custom tool named `wait` doesn't satisfy the check, so rename it first, together with its earlier calls in `messages`. On a message thread, continue requests can't carry `tools`; replay the conversation in a new create request that declares the wait tool.

**Is it still available after the last message?** If not, the error is `must leave the wait tool available after its last message`. Mid-conversation tool changes can cause this in two ways: a `tool_removal` block withdraws the wait tool, or a `tool_addition` block defines a custom `wait` tool that replaces it. Each has its own fix, so identify which one happened, and undo both if you find both.

New teammates often assume availability stops mattering when the work is done. It doesn't: while a running or late result remains in `messages`, the rule applies even after every call has ended.